**Finding the MCP Inspector's connection client**

Anyone looking for the experimental connection client of the MCP (Model Context Protocol) Inspector will not find it behind a launcher option. The mode flags of `mcp-inspector` cover only three clients: web, CLI, and TUI. The connection client is a separate command that the same package installs alongside the launcher. It is used without any mode flag, and its name is `mcpdo`.